Every Monday, Aisha at a retail chain's head office does the same round of chores for Claude Enterprise: a team asks to be let in, someone wants a tool connected, and finance asks about costs. She handles each request by instinct and wonders whether any training was written for someone with her routine.

The Claude Academy course "Deploying Claude Enterprise with Confidence" describes its intended learner in nearly those terms. That person is in the admin console every week, opening connectors, reading the analytics dashboard, deciding which team gets access next, and revisiting spend caps. For Aisha, the course offers a way to work through the five decisions that shape how Claude works for her organization: Structure & Identity, Access, Governance, Spend, and Visibility.